**Channel instructions (`instructions`): accepted text**

`instructions`, shown as Channel instructions in claude.ai, is standing guidance that Claude reads in every session. The Claude Tag API (beta, Claude Enterprise only) trims leading and trailing white space from the text and then allows at most 8,192 characters. A blank value is not stored: sending one clears the instructions. This setting is distinct from a Bundle's instructions, which claude.ai labels simply Instructions and which are separate from the six Claude Tag settings.